How widely have companies taken up AI, and does the answer change by industry or by size? An investor drafting a thesis needs the overall picture and both breakdowns.

The AI Index, the part of Ramp Data that shows how businesses are spending on AI, is reachable by Claude users through the Ramp Data MCP in the Claude marketplace. The MCP has three AI Index tools:

```
ai_index_get_adoption
ai_index_get_adoption_by_sector
ai_index_get_adoption_by_size
```

All three are named for adoption. `ai_index_get_adoption` carries no qualifier, while `ai_index_get_adoption_by_sector` adds a sector breakdown to the name and `ai_index_get_adoption_by_size` adds a size breakdown. For the investor, the first corresponds to the general question, the second to the industry question, and the third to the size question. The listing says Ramp Data comes from billions of dollars in real corporate spend.